**`description` (Update Federation Rule)**

`description` is an optional string-or-null body parameter of the Claude API's Update Federation Rule endpoint, limited to 2000 characters. A string replaces the description of the workload identity federation rule. Omitting the parameter leaves the current text unchanged. Sending `null` clears it, and the field is then stored as an empty string.

```json
{
  "description": null
}
```